A wine importer's Claude Enterprise organization has collected dozens of teams over the years. The developer asked to check who belongs where has started with the largest ones, and after a day of warehouse lists has found nothing that matters.

A group membership audit with the Admin API starts from a different question: which groups carry sensitive roles? List the groups, which needs the `read:rbac_groups` scope, and record three fields for each: `id`, `name` and `role_ids`. The role IDs show which groups deserve a member-by-member review. To put names to the organization's custom roles, list them with the Python SDK (`read:members` scope):

```python
client = anthropic.Anthropic()

roles = client.beta.organization.rbac_roles.list(limit=20)

for role in roles:
    print(f"{role.id}: {role.display_name}")
```

Keep the sensitive list as role IDs, since Anthropic might rename a role that it provisioned.